The `keys` list in Anthropic's Python session example for the Claude API bash tool names three credentials to strip from the shell's environment:

```python
keys = ["ANTHROPIC_API_KEY", "ANTHROPIC_AUTH_TOKEN", "ANTHROPIC_IDENTITY_TOKEN"]
unset = [arg for key in keys for arg in ("-u", key)]
```

The comprehension places `-u` before each name. Those arguments go into the command that launches the shell, `["/usr/bin/env", *unset, "/bin/bash"]`, which is passed to `subprocess.Popen`. As a result, the commands that Claude requests and your application runs do not inherit the API key or either token.